# Questions and Answers on the Public Surface of `@anthropic-ai/sdk`

These answers follow the CLAUDE.md of the anthropic-sdk-typescript repository, home of the Anthropic SDK for TypeScript.

**Which parts of `src/lib/` count as public?**
All of it apart from `src/lib/internal/`. The `exports` map of the package blocks that directory and `src/internal/` in the same way. SDK-only plumbing is kept in `src/internal/`, shared primitives like `sleep` in `src/internal/utils/`, and public API types in `src/core/`.

**Can a caller catch the SDK's failures in one place?**
Yes. Failures stemming from SDK- or API-specific logic throw `AnthropicError` or a subclass. Those that are API failures are `APIError` or a subclass.

**What does a stream throw when it receives an error event?**
A plain `APIError`, without a status.

**What can be read from an `APIError`?**
It has members for the properties that every error body shares; any the body lacks are `null`. With error codes there are two more members, `errorCode` and `details`, and the class for a particular code narrows both.

**May the repository's tests use SDK internals?**
They are expected to. A test that needs to parse server-sent events (SSE) reuses an internal such as `_iterSSEMessages`, and contributors are told not to write a second SSE parser.

**How should those tests be organized?**
`test.each` handles cases that differ only in input, and snapshots hold large expected values. Whenever a header merge rule is added, `tests/buildHeaders.test.ts` needs a case for every `HeadersLike` shape.